Read-only credentials in a Claude Tag Bundle are ones that the Claude Tag API (beta, Claude Enterprise organizations only) can neither update nor delete. A credential of a type that the API can't add is one example. You can recognize them by `read_only` being `true`. The Java and PHP SDKs name that field `readOnly`, and the C# and Go SDKs name it `ReadOnly`.